`#[Constrained(minimum: 0, maximum: 150)]` looks like a hard limit on the property below it, but the Claude API does not enforce it. In the Claude PHP SDK's structured outputs models (classes that define the JSON schema for Claude's response), both bounds are removed from the sent schema. Claude sees the range only in the field's description, and the SDK validates the response against it.

```php
#[Constrained(minimum: 0, maximum: 150)]
public int $age;
```